Gabriel is wiring up one-click linking between his wiki product and customers' Claude organizations. His authorization server sends the browser back to Claude without saying which server the response came from.

Express admin setup for Enterprise Managed Auth (Claude Team and Enterprise plans), in which an administrator clicks **Connect** in Claude and approves one consent screen, requires that it does. Every redirect back to Claude includes the `iss` parameter defined in RFC 9207, set to the `issuer` value from the server's own metadata. This `iss` identifies Gabriel's authorization server. His metadata must also declare support for the parameter:

```json
{
  "issuer": "https://auth.example.com",
  "authorization_response_iss_parameter_supported": true
}
```

With that metadata, each redirect to Claude carries `iss` with the value `https://auth.example.com`.